# How to steer a Managed Agents agent toward workflow runs

Claude Managed Agents (beta) divides control over multi-agent work. The developer determines which approaches exist for an agent and may restrict it to listed agents. The timing belongs to the agent. These steps cover the developer's share for an agent that should use dynamic workflows, which are programs the agent writes to run many agents in the background.

**1. Add the `multiagent` block to the agent's definition.** The block has a `type`:

```json
{
  "multiagent": { "type": "multiagent_20261001" }
}
```

Amazon Bedrock is the exception: the block there accepts only the `coordinator` type, and neither `multiagent_20261001` nor advisor models are available.

**2. Decide which approaches stay on.** This type lets one agent combine subagent delegation, dynamic workflows and an advisor model. Each of the three has its own on/off choice.

**3. Say in the system prompt when a run is wanted.** Workflows suit most jobs that need more than one agent: those with many pieces, those that parallelize, and long tasks that should finish sooner. Audits, migrations, deep research and cross-checking are typical. An instruction might read:

```text
Use a workflow run when a request splits into many pieces that can
proceed in parallel, such as researching a list of suppliers.
Answer single questions yourself.
```

**4. Set a session budget.** Every agent inside a run uses tokens. A session budget caps what the session spends, and workflow runs fall under that cap. The amount is expressed in cents, so "500" means $5.